**Add > Upload plugin** installs a Claude plugin from a file for chat and Cowork, and it takes a zip of the plugin folder. Claude Code's counterpart is the `--plugin-dir` flag, which takes a path and loads the plugin for one session only:

```
claude --plugin-dir <path>
```